**Tool search tool: what the application does next**

After the tool search tool surfaces a deferred tool (one marked `defer_loading: true`) and a Claude 4.5 or later model calls it, the Claude API response closes with `stop_reason: "tool_use"`. The next move belongs to the application: it runs the discovered tool and sends the output back in a `tool_result`. This is the standard handling for tool calls, with no special procedure for tools that were found by search.